**New to Claude Managed Agents and using Java. There are agents, environments and sessions, so which one holds my prompt and my choice of model?**

The agent does. Model, system prompt and tools are all configured on the agent object in the beta API:

```java
var agent = client.beta().agents().create(AgentCreateParams.builder()
    .name("Coding Assistant")
    .model(BetaManagedAgentsModel.of("claude-opus-5-6"))
    .system("You are a helpful coding assistant.")
    .addTool(BetaManagedAgentsAgentToolset20260401Params.builder()
        .addConfig(BetaManagedAgentsWebFetchToolConfigParams.builder().enabled(false).build())
        .addConfig(BetaManagedAgentsWebSearchToolConfigParams.builder().enabled(false).build())
        .build())
    .build());
```

These classes come from `com.anthropic.models.beta.agents`. The example leaves the web fetch and web search tools off; enable them only when the job needs the web. Sessions refer to the agent and use its configuration. One exception exists: a session can replace these settings for itself alone through the `agent_with_overrides` form of `agent`.